After a rebrand, a craft brewery wanted the old company name gone from the labels on its service logins. A loop renamed most of them, while four answered `400` with `credential_read_only`.

The loop sends `POST /credentials/{credential_id}` with a new `display_name` to the Claude Tag API (beta, for Claude Enterprise organizations only). The error means that the target Bundle credential has `read_only` set to `true`; the field is `readOnly` in Java and PHP and `ReadOnly` in C# and Go. The API can read such a credential, but it refuses both updates and deletes, so deleting the four and adding them again from code is blocked by the same error.

The developer checks `read_only` before each update and prints the `id` of every skipped credential. A colleague then renames those four in claude.ai.